Devon's script is meant to show which employees asked for a connector in his company's Claude Enterprise account. The key is right and the connector ID is right, yet every call comes back `404`, and he has started to suspect the URL is wrong.

He left out a header. The List Connector Request Requesters endpoint belongs to the Connectors API, which is in beta, and every request to it must carry this line:

```
anthropic-beta: ce-connectors-2026-09-16
```

Without the header the API returns `404`, exactly as if the endpoint did not exist, so the status alone looks like a bad path. Devon adds `-H 'anthropic-beta: ce-connectors-2026-09-16'` to his call to `/v1/organizations/connector_requests/{directory_connector_id}/requesters`. If `404` persists, another known cause is that no current member has asked for that connector. The Connectors API is limited to Claude Enterprise organizations without HIPAA readiness enabled.